A winery's membership site publishes long monthly letters in the chatty voice of its founder. The developer is switching the drafting step to Claude Opus 4.8 and intends to change only the model, keeping style instructions that were tuned months ago.

The style instructions deserve a fresh check first. Prose style on long-form writing might shift with any new model, and Claude Opus 4.8 is no exception. Its baseline leans direct and opinionated, with minimal validation-forward phrasing (wording that opens by affirming the reader) and sparing emoji use. A product that relies on a specific voice should re-evaluate its style prompts against this new baseline.

For the winery, that means generating a few letters on Claude Opus 4.8, reading them beside earlier ones, and revising the prompt where the voice has drifted. If the drafts sound cooler than the founder does, an explicit request for a warm tone belongs in the prompt.